# Decision Guide: Choosing a Key for MCP Registry DNS Authentication

DNS authentication for the official MCP Registry (in preview) relies on a TXT record that carries a public key. Three ways to produce that key are compared here.

**A local Ed25519 key fits when you have OpenSSL 3.0 or later.**

```bash
openssl genpkey -algorithm Ed25519 -out key.pem
openssl pkey -in key.pem -pubout -outform DER | tail -c 32 | base64
```

The output is the `p=` value of a `v=MCPv1; k=ed25519` record. The default macOS binary is LibreSSL and stops with `Algorithm Ed25519 not found`. Mac users can run `brew install openssl@3` and replace `openssl` with `/opt/homebrew/opt/openssl@3/bin/openssl` (Apple Silicon) or `/usr/local/opt/openssl@3/bin/openssl` (Intel).

**A local ECDSA P-384 key fits a Mac without OpenSSL 3**, since this path works on LibreSSL.

```bash
openssl genpkey -algorithm EC -pkeyopt ec_paramgen_curve:secp384r1 -out key.pem
openssl ec -in key.pem -text -noout -conv_form compressed | grep -A4 "pub:" | tail -n +2 | tr -d ' :\n' | xxd -r -p | base64
```

This compressed, base64-encoded public key goes into a `v=MCPv1; k=ecdsap384` record.

**Google KMS fits when you want the signing key created in a Google Cloud keyring.** Run `gcloud auth login`, set the project and create a global keyring, then:

```bash
gcloud kms keys create "${MY_KEY_NAME}" --default-algorithm=ec-sign-ed25519 --purpose=asymmetric-signing --keyring="${MY_KEYRING}" --location=global

gcloud auth application-default login

mcp-publisher login dns google-kms --domain="${MY_DOMAIN}" --resource="projects/${MY_PROJECT}/locations/global/keyRings/${MY_KEYRING}/cryptoKeys/${MY_KEY_NAME}/cryptoKeyVersions/1"
```

The second command enables Application Default Credentials (ADC), which the `mcp-publisher` tool needs in order to sign. The third is a first login attempt whose purpose is to display the public key as an "Expected proof record", the `v=MCPv1; k=ed25519` TXT record that you copy into DNS.